**I set an org default model in Claude Enterprise, but our developers' Claude Code CLI starts on something else. Which products does the default cover?**

The organization default model applies to new conversations in chat, Claude Cowork, the unified Claude experience, Claude Code (CLI 2.1.199 or later), and Claude for Microsoft 365. For your developers, check three things. First, the CLI must be version 2.1.199 or later. Second, a model pinned for Claude Code through managed settings takes precedence over the org default for the CLI and IDE. Third, when the selected model isn't available in a product, Anthropic's recommended default is used there instead.